An approval callback is one check you can configure on the beta browser and computer toolsets in Anthropic's Python and TypeScript SDKs; a URL policy for the `navigate` action is another. The SDK is what runs these checks. A call from Claude that passes them is sent on to the driver, the code you supply to operate the browser or desktop. A call that does not pass is not sent to the driver.